# Troubleshooting: Claude Code Makes the Same Mistake Again in a Repo

**Symptom.** In a Claude Code session, Claude makes an error that someone on the team has already corrected once before.

**Where to look.** Open CLAUDE.md, the file Claude reads at the start of every session. It holds the context a new teammate would need, and alongside conventions, commands and architecture, that includes the mistakes the team encounters most often.

**Fix.** Apply the working rule for this file: once Claude has made a mistake twice, the correction is written into CLAUDE.md. The sample file for an insurer's customer portal in Claude Academy's AI-native SDLC playbook gives these corrections their own heading and phrases them as direct prohibitions:

```markdown
## Things Claude gets wrong
- Do not log request or response bodies in claims-api; they can hold PII.
- Do not bump dependency versions; the platform team owns them.
```

Each of those lines says what not to do and why.

**While editing.** Look for stale entries to remove. CLAUDE.md should stay shorter than a page, since all of it is read at session start and outdated material occupies context without any benefit.

**Checking whether the file is working.** Count how often Claude repeats a mistake that CLAUDE.md should have caught. That rate is the leading indicator for the file, and the corrections and changes made to it should be tracked in Git history. The lagging indicator comes from PR history: the time a new team member takes to reach a first merged PR.